**Collecting values from our cloud teams ahead of time so I can fill in Anthropic's account-linking form in one sitting. What do I ask each team for?**

The form opens when you click **Link account** at https://portal.anthropic.com/linked-accounts in the Verification Portal. Ask for these values:

- **AWS team:** the 12-digit account ID.
- **Google Cloud team:** the project ID. Say so explicitly, because the form takes the project ID and not the project number.
- **Microsoft Azure team:** two values, the subscription ID and the directory (tenant) ID.

In the form, select the cloud, enter the ID and click **Next**. The portal then shows the setup for that account.